**Three kinds of tools that a script in the code execution container cannot invoke**

An agent on the Claude API may combine a custom database tool, tools from an MCP connector, and the browser use or computer use toolset. Code that Claude writes cannot call the connector's tools, and it cannot call either toolset. The limit belongs to programmatic tool calling, which runs on code execution tool version `code_execution_20260120` or newer. In the case of `browser_toolset_20260801` and `computer_toolset_20260801`, the limit shows up in `allowed_callers`, the field naming who may invoke a tool, where nothing but `"direct"` is accepted.